**Q: Just want sane starter values for a first Claude request in Go. Which model, what token limit, and where does error handling go?**

The basic example for the Claude API Go SDK uses Claude Opus 5.6, written as `Model: "claude-opus-5-6"`, together with `MaxTokens: 16000`. The error check sits immediately after `client.Messages.New` returns, before anything reads the response, and it stops the program with `log.Fatal(err)`.

```go
response, err := client.Messages.New(context.Background(), anthropic.MessageNewParams{
    Model:     "claude-opus-5-6",
    MaxTokens: 16000,
    Messages: []anthropic.MessageParam{
        anthropic.NewUserMessage(anthropic.NewTextBlock("Explain goroutines briefly.")),
    },
})
if err != nil {
    log.Fatal(err)
}
```

Only after the `if err != nil` test passes does the code move on to the blocks in `response.Content`.